**Beta plugin types renamed in Anthropic Ruby SDK 2.21.0**

The errors and details types for six plugin errors lost their Beta prefix and moved out of the beta namespace in Anthropic Ruby SDK 2.21.0 (2026-12-14), a change affecting beta callers:

```
plugin_name_taken
registration_pending
scan_failed
scan_pending
skill_name_taken
unsupported_charset
```

Plugin types that had been nested under each use became shared named types, and the target of an installation setting lost its `organization_member` variant.